**Q: Our team's AI agent keeps missing decisions we made in standup or sorted out over DMs. Everyone on the team knows about them, so why doesn't it?**

The people know because they were there or heard about it later. For an agent, anything that isn't written down and accessible doesn't exist, so a choice made aloud in a meeting or inside a direct message it can't read is invisible to it. Claude Academy's course on human-agent teams addresses this by having the team make all the ways it works open and shared by default. The working rule is specific: when a decision happens in a meeting or a DM, someone posts it the same day. For example, if standup moves a deadline, one attendee posts that change in the team's shared space before the day ends.